Access for verifying a linked cloud account is read access on all three clouds, though its reach varies. With a Google Cloud project, Anthropic can read basic project details and the IAM policy. With an Azure subscription, Anthropic can view resources, settings, and some data such as logs, through the Reader role. With an AWS account, the Verification Portal's setup provides a role whose sole permission is reading its own definition, and that role is called `AnthropicVerification`.